# Troubleshooting Claude Tag after removing a Slack channel's scope

Claude Tag is the Claude app that works in Slack channels. An Owner deletes a channel's transcripts and memory with **Remove this scope** on the channel's page, for instance after protected health information (PHI) was posted there. Two effects can follow.

## Claude no longer replies in the channel

**Cause.** If Claude is off by default on the **Slack** page under **Claude's access > Channels**, a channel whose scope was removed inherits that off setting.

**Fix.** Set the channel up again on the **Channels** tab, then turn on its **Enable Claude Tag in this channel** switch.

## Claude still knows the information in other channels

**Cause.** Claude keeps separate notes per channel, but from a public channel it can also save workspace notes, which inform its replies throughout the workspace. Those are stored with the workspace, so removing the channel's scope leaves them in place. Private channels don't cause this: their notes stay in the channel's own store and aren't read elsewhere.

**Fix.** An Owner opens the workspace's page on the **Channels** tab, chooses **View memory files** from the **⋯** menu, and deletes any note containing the information. The note disappears from what Claude reads in every channel right away. When the information is PHI, also email privacy@anthropic.com to request deletion of retained data that the admin controls don't delete.

## Checking what Claude remembers

Any person in a channel can ask Claude what it remembers there and tell it to fix or delete a note. Owners can view, edit, and delete notes through **View memory files**, which is also on a channel's page when that channel has its own memory. The **Activity** page's **Memory** tab opens the same files.